A farm-advice app sends soil samples to a lab service and lets the grower keep asking Claude about planting dates until the numbers arrive. On some of those arrivals, the request fails with `` `tool_result` blocks must come before other content ``, and the developer wants to know what the wording points at.

The app relies on async tools in the Claude Messages API: the lab call first gets a result with `status: "running"`, and the numbers come afterward as a late result, a further `tool_result` for that call. This 400 `invalid_request_error` says that something else, such as the grower's text or a field photo, was placed ahead of the late result. That content may be in the late result's own `user` message. It may also be in the `user` message just before, since the API merges consecutive `user` messages. Rearranging so that the results lead clears the error.